**Why a Claude Tag channel setting reads as `null`**

A `null` setting on a Slack channel in the beta Claude Tag API, available only to Claude Enterprise organizations, can mean that the value is inherited and not stored on the channel. Such a read can't reliably say whether Claude is on there, which is a question about the settings that actually apply. This stored-only view is what Get Slack Channel returns for a `slch_` ID when the request omits `include_inherited` (`includeInherited` in Java and PHP, `IncludeInherited` in C# and Go).